Five platforms can serve the agents in Claude Commerce Agents: the Anthropic API, GCP Vertex AI, AWS Bedrock, Microsoft Foundry, and an in-house gateway. A deployment that needs to reach any one of the five has two runtime paths that cover all of them in the `anthropics/commerce-agents` repository. Those paths are the Messages API runtimes and the Claude Agent SDK runtimes, each listed as supported across the full row.